A head of treasury wants fresh blockchain data in Tres Finance for every wallet her company has, and she has no wish to list them one by one.

Step 3 of the `tres-data-collection-commit` skill, in the TRES Finance plugin for Claude Code, asks "Which wallets should I collect data for?" and offers two answers: all wallets in the org, or specific wallets that the user picks. She answers all wallets.

For that choice, the skill tells Claude to set `internalAccountIds` to `null`. This variable of the `triggerCommit` mutation otherwise carries an array of wallet IDs. There are two ways to do it: omit the field from the mutation variables, or pass `null` explicitly. Either way, the commit, Tres Finance's on-chain data collection, runs across every wallet in the org.